Unarchiving makes an archived Claude project active again, and it can be done in two ways. From the archived projects tab on the Projects page, locate the project, click the three dots ("..." button) in the upper right corner, and select "Unarchive." From the project itself, navigate to it, click the "..." button in the upper right corner, and confirm the unarchiving.